Hours after an error, a sports statistics aggregator still shows its session as active, though no new match data appears.

This can happen in Claude Managed Agents (beta) with async tools. After a stop other than the budget, the server can still pause the agent's scripts because much of their output is unread. Unless a call waits on the application, the primary thread stays `running` until it gets a message or an interrupt, so the aggregator should send one. After a few hours with neither, the server sends a `session.error` event and the thread goes idle with `retries_exhausted`.

In two cases the server ends the paused scripts instead. One is a subagent's thread. The other is the primary thread after an `exhausted` error (a `session.error` whose `retry_status` type is `exhausted`) from outside a model request, the stop at which a message ends scripts.